**When the metric is a ranking or the eval is small**

Rankings and pairwise orderings are computed across cases, so they break apart when only a slice of the eval is scored. A small set is likewise a poor candidate for division. For a Claude-powered app being improved round by round under either condition, score all cases each round, repeat each prompt several times to reduce noise, and pick a few specific failing transcripts to study for the next change. This approach replaces the default train/test split with an unsplit set plus reps.